A digital services manager has developers who want Claude Code and policy writers who want Claude Desktop and Claude for Microsoft 365. She owns their Claude for Government organization and needs to let people sign in to these applications.

The **Products** step of the organization setup wizard has a switch for each Claude product that members sign in to, such as Claude Desktop, Claude Code, and Claude for Microsoft 365. Turning a product on allows the organization's members to sign in to that application. There is one exception: if the tenant administrator has turned the product off for the whole tenant, the organization's switch doesn't let members in. She turns on the three products her teams asked for. If members still can't sign in to one of them, she checks with the tenant administrator about whether it is off for the tenant.